**Where's the widest choice of models for driving a desktop?**

*I want to benchmark as many Claude models as I can on computer use, and I can sign up anywhere.*

Four platforms share the longest list: the Claude API, Claude Models on Google Cloud (Anthropic managed), Claude Models on Google Cloud (Google managed) and Microsoft Foundry (hosted on Anthropic). On each, the computer use tool is available, not beta, through the Messages API for 14 models:

- Claude Fable 5.2, 5.1 and 5
- Claude Mythos 5.2, 5.1 and 5
- Claude Opus 5.6, 5.5, 5 and 4.8
- Claude Sonnet 5.6, 5.5 and 5
- Claude Haiku 5.5

The three AWS routes and Microsoft Foundry (hosted on Azure) each omit at least one of these.